**Shortest retention period, and how long is a "month"?**

*Can I set one-week retention on Claude Enterprise? Also, is "3 months" calendar months?*

No on both counts. The minimum custom data retention period on a Claude Enterprise plan is 30 days, so a one-week period isn't possible. Months aren't calendar months either: each one is counted as 30 days, whatever its real length. A three-month retention period therefore equals exactly 90 days. Those days are counted from the last observed activity, which is the last message for a chat and the last update for a project. A Primary Owner or Owner sets the period for the organization.